To bill clients per document, a contract-redlining startup multiplies input tokens by one price and output tokens by another. The totals never agree with what Anthropic charges.

A Claude API response's `usage` object holds five token counts, and each has its own rate:

- uncached input, at the input price
- 5-minute cache writes, at 1.25x the input price
- 1-hour cache writes, at 2x the input price
- cache reads, at a price that differs by model
- output, at the output price

Cache writes and reads come from prompt caching, which reuses repeated context between requests. A document usually takes several requests, so the developer prices every request this way and sums across the task. The Usage and Cost Analytics API reports the aggregate. With the advisor tool (beta) or compaction enabled, some tokens appear only in `usage.iterations`, and the sum must run over that instead.